A shift supervisor's factory schedules and tracks every job in its shop-floor execution system, and the ERP contains no jobs at all. She fears a combined report will flag each job as unmatched. Claude for Manufacturing records where production work orders come from. The answer is "ERP" when the `workorder` record type is present and returns this plant's work orders. It is "MES only" when the ERP holds none, as happens at plants that run production in the MES (manufacturing execution system). In that case the `data-consolidate` skill takes work order identity from the MES export and reports "work orders: MES only, per the plant profile", rather than listing hundreds of mismatches.